**Our codebase calls Claude's Messages API from about forty places. Do I really have to edit each call to pick an inference location?**

You don't have to. The Messages API offers two routes to data residency. One is per request: add `inference_geo` with `"us"` (US-based infrastructure only) or `"global"` (any available geography) to a `POST /v1/messages` call. The other is per workspace: set a default inference geo, the `default_inference_geo` setting in the Claude Console.

With forty call sites, the workspace default saves the edits, while the request parameter suits calls that you want to control individually. One platform exception matters: on Claude Models on Google Cloud (Anthropic managed), the workspace's inference geo settings are not configurable.